Detection of malicious skills and plugins in Claude Desktop on third-party (3P) varies with the model doing the checking, and that model comes from the organization's model list. The app ranks Opus above Sonnet, Sonnet above Haiku, and Haiku above any other model on the list. This ranking is how Claude Desktop picks the model for skill scanning, its check of the skills and plugins that users add.